**Troubleshooting: one variant looks slower in a Claude API eval**

*Symptom.* An eval compares two variants of a Claude application (for example, two prompts), and one shows higher latency with no obvious reason. Before blaming the model, check whether the test rig produced the difference.

*Cause 1: the timer wraps too much.* The model-latency column should cover the final successful request and nothing else. If it also includes client-side retries, backoff sleeps, time spent queued locally behind a semaphore, or post-processing, then the variant that happened to meet more transient errors appears slower. Narrow the timer to that last request. Total wall-clock time can live in its own column if it is useful.

*Cause 2: unequal cache state.* When one variant ran with a warm cache and the other ran cold, part of the latency gap, and part of any cost gap, comes from the order of the runs. To detect this, look at the cache-read tokens for each variant and flag the comparison if the cache-read share is materially different. This check relies on each row holding input, output, cache-read and cache-write counts copied from the response's `usage` block.

*Cause 3: a slow tool in an agentic eval.* If the eval records only one total per episode (a whole agent run), time spent in a sluggish tool looks identical to time spent waiting on the model. Log timing, tokens and cost for each model call and each tool call separately, then see which kind of call accounts for the extra seconds.